Research preview status of an existing MCP tunnel in claude.ai shows up on the tunnel's page in any of three ways: a **Beta** badge, a **Beta token**, or the absence of a **Connect tokens** section. For a tunnel like this, read the guidance on upgrading from research preview before the Claude Enterprise expiry and renewal steps. Only a leaked credential takes priority over that.